# Troubleshooting the GitHub connector in Claude Desktop on 3P

These entries concern a `managedMcpServers` entry with `server` set to `github` in Claude Desktop on 3P (third-party).

**The connector is missing on some devices.** Check whether the entry has a `clientId`, the GitHub OAuth app client ID. Older app versions discard an entry that lacks one. Update those devices.

**Connecting through the GitHub CLI does not work.** An entry without `clientId` relies on the person's `gh` sign-in, so `gh auth login` has to be run beforehand. For GitHub Enterprise Server, the command needs `--hostname` as well.

**The entry points at an Enterprise Server address with a port.** The `host` field holds the instance's base URL and is left blank for github.com. Once a port is part of it, a `clientId` is required.

**The `scope` value has no effect.** There are two things to check. The space-separated OAuth scopes in `scope` need a `clientId`. They are also ignored for GitHub Apps, whose registration determines the scopes. With `scope` unset, Desktop's defaults apply.

**Claude keeps asking before it changes things.** This is expected. Tools that change something are approved by a person per call or, outside Code, per task, unless `toolPolicy` says otherwise. In an Auto mode task, the safety check decides.

**A wildcard `allow` did not cover a merge or push.** Neither `"*"` nor another wildcard reaches `merge_pull_request`, `push_files`, `create_or_update_file`, `delete_file`, `actions_run_trigger`, `pull_request_review_write` or `delete_repository`. Allow the tool by name, and set that rule through MDM, a server that MDM names, or the Admin Console.